`DELETE /v1/organizations/users/{user_id}` removes a member from a Claude Enterprise organization through the Admin API and returns their seat, if they had one, to the pool. For offboarding, get the `id` first with an email lookup, shown here in the Python SDK:

```python
client = anthropic.Anthropic()

users = client.organization.users.list(email="departing@example.com")

for user in users:
    print(f"{user.id}: {user.email} ({user.role})")
```

No member comes back if the person never joined. In that case, list invites and withdraw their `pending` invite.